Priya maintains a small open-source library in the hours before her day job. Each morning she loses the first stretch of her time to reading through the repository and starting changes, and she wonders whether some of that work could be waiting for her when she sits down.

Routines in Claude Code are pitched at this wish. The description of the Code with Claude session on building a proactive agent workflow with Claude Code says that routines "turn Claude Code into a proactive teammate that reads your repo and opens a PR before you've opened your laptop." A PR is a pull request. By that account, Claude Code goes first: it reads the repository and opens the pull request, and Priya arrives afterward. The session's page on claude.com offers a recording, which she can watch to see a routine built.